**Q: Before I ship a clock to my Claude agent: what exactly do I implement, and is it safe to roll out without testing?**

Implement two changes. Show the model the elapsed time on every request, and state that time matters. That statement can go in the first `user` message or in the system prompt.

Don't skip the testing, because the speedup can come with lower quality. When Anthropic applied both changes to a single Claude Opus 5.5 agent at `medium` effort, the average score on DRACO, a research benchmark, dropped 4.1 points. The score on an internal physics set dropped 3.0 points. Run your own tasks with and without the two changes, compare the scores, and adopt the technique only if the loss you see is one you can accept.